**Q: We already run a big security scan before every release and every audit. Why would Anthropic's AI-native SDLC playbook want us scanning more often than that?**

The playbook's argument is that a security scan is "a point-in-time statement about a codebase under a particular model, and both halves go stale." The code changes every week, and each model generation finds vulnerabilities that the previous one missed. When scanning is an event before a release or audit, code written in between is covered only by whatever PR review caught, and the backlog is worked down by hand until the next event.

Its recommendation is to run scans on a schedule with no human in the invocation path, and to send what they find through the same gates as any other change to the codebase.